# Who Holds the Subscription List in MCP Events

SEP-3415, the Model Context Protocol (MCP) Events extension proposal, was created on 2026-10-05 and has Final status. It records the design as accepted, and the current MCP specification is authoritative for later changes. The proposal lets a client subscribe to upstream happenings, such as a GitHub push, in three delivery modes: poll (`events/poll`), push (`events/stream`) and webhook (`events/subscribe`).

In every one of these modes, subscription state belongs to the client. The server offers no method that lists subscriptions. The client keeps its own registry and can reconstruct what the server holds whenever it needs to. In webhook mode it repeats `events/subscribe`, which is idempotent. In poll or push mode it resumes from its stored cursors, the opaque server-defined positions that mark where delivery left off.

Abandoned webhook subscriptions are handled by time. A webhook subscription lives under a TTL that the client refreshes, so one left behind by a crashed client expires, and no listing is needed to find it. No-expiry subscriptions are the exception. A server that grants one accepts the duty of cleaning it up, through failure-based collection.

Two error codes tell a client that its registry and the server disagree. `NotFound` (`-32023`) reports an entity that does not exist: either an unknown event name or, on `events/unsubscribe`, a key that matches no subscription. The method implies which is meant, and `data.kind` MAY settle it with `"event"` or `"subscription"`. `Forbidden` (`-32024`) reports that the authenticated principal is not permitted for this event with these arguments, or that its access was revoked. The proposal marked both numbers as provisional until its acceptance.